**Strange one. My Zoom web meeting sort of joins, then the screen goes black and the console says it can't read properties of undefined, something about `toString`. Where do I start looking?**

Start with the object that you pass to `ZoomMtg.join()`. For the Zoom Meeting SDK Web Client View, the zoom-meeting-sdk-web-client-view skill in the partner-built Zoom plugin describes these symptoms together: the join partially succeeds, the screen turns black, and the console shows errors like `Cannot read properties of undefined (reading 'toString')`.

The skill's fix is to sanitize the optional fields before calling join. In practice, that means that optional keys such as `userEmail`, `tk` and `zak` should not go into the join payload with `undefined` values.